**Looking for a way to give someone Claude as a present**

Someone who wants to pay for a friend's or colleague's Claude plan as a gift is unable to do so right now, and there is no announced date on which that will change. The product in question is the Claude gift subscription. Its purchasing is currently unavailable, and Anthropic does not yet have a return date to offer.